**Streaming thinking summaries: display order**

Streaming thinking summaries is a user interface pattern for the Claude API that puts content on screen in two stages. First, the application renders the summary of Claude's thinking, the reasoning that precedes an answer, as it arrives. Afterward, it renders the answer. Writing the summary has no charge, although the full thinking is billed as output tokens. An interface that also reports `thinking_tokens` has to wait for the final `message_delta` event, the only one that carries `output_tokens_details`.